An analyst who wants to ask a financial data provider a question in natural language, and get back an answer with source citations, needs Claude to be connected directly to that provider. In Claude for Financial Services, that direct connection is made by connectors built on the Model Context Protocol, abbreviated MCP. The organization must have the product itself and hold a valid license for each provider it connects.